**Advisor tool on Claude Models on Google Cloud (Anthropic managed)**

The advisor tool lets a faster, lower-cost executor model consult a higher-intelligence advisor model in the middle of generation. On Claude Models on Google Cloud (Anthropic managed), the feature is in beta and is offered through the Messages API, where it is added to the request's `tools` as type `advisor_20260301`. The Messages API is the only API listed for the advisor tool on this platform. Its availability has no Managed Agents entry.